Starting small and adding depth later is a normal path for an Agent Skill. The first version may be nothing more than frontmatter metadata and Markdown instructions in `SKILL.md`. Later versions can place guides, references and examples in neighboring files, none of which Claude loads until a task requires them. The main file then works like an onboarding guide's table of contents, telling Claude where each detailed topic lives. This arrangement is known as progressive disclosure.